# Decision Guide: Escalating a Deploy or Rollout Problem

This guide follows the example deploy-rollout triage reference in Anthropic's On-Call Kit (`skills/triage/references/deploy-rollout.md` in anthropics/oncall-kit). Its thresholds are fictional example content, meant to be replaced by a team's own.

**How urgent is it?**

| Situation | Response |
|---|---|
| Deploys are blocked fleet-wide | Page-severity per `ONCALL.md` |
| A regression is actively hurting users | Page-severity per `ONCALL.md` |
| One service's deploy is stuck and a workaround exists | Business-hours ping to the service owner |

**Is something rejecting work it used to accept?** The reference holds that enforcement layers fail closed while enrichment layers fail open. Fail-closed layers give the most misleading errors in the chain, so the responder should name which dependency degraded. Its example of such a layer is an org-wide policy or admission change that stops deploys fleet-wide while the deploy system itself is healthy.

**Was the mitigation applied by hand?** If so, treat it as temporary. Deployment automation will re-apply its template over a manual change, which means the manual path only buys time and, in the reference's words, "only the template version is real."

**Has the fix had long enough to work?** A grant or config fix is expected to resolve the problem about 30 minutes from merge. A template fix is expected to take one apply cycle.

**What if that window passes with no improvement?** Consider the hypothesis wrong. Return to the reference's first checks, the ordered list that begins with building a timeline of recent changes, and this time rule the receiver's log in. That log is the access log of whichever system should be getting the calls.